Claude Desktop is the link that lets Claude Cowork use local file access, browser use, and computer use from the web or mobile. These three features work on those devices through the desktop app, which has to be open on the user's computer. Browser use has one exception: Claude in Chrome can work with the app closed, while the built-in browser needs Claude Desktop open.